Undoing a mid-session settings change in the TypeScript Agent SDK usually restores the value that the `settings` option of `query()` supplied at startup, or failing that, one from a lower-precedence source. The model is one of the exceptions, going to Claude Code's default model regardless of a `model` in a settings file. Setting the key to `undefined` undoes nothing, because it vanishes during JSON serialization. The way to clear a key is to pass it as `null` to `applyFlagSettings()` in streaming input mode.

```typescript
// q is the Query object returned by query()
await q.applyFlagSettings({ hooks: null });
```